**Q: Once a Claude Enterprise MCP tunnel is running, does anything in it expire, or can I leave it alone?**

Things do expire, so plan for it. Four items make up the tunnel credentials:

- The connect token, which `tunnel-client` uses to connect out to Anthropic.
- The setup token, which the `setup` component uses to add the certificate authority to the tunnel.
- The certificate authority (CA), which signs the proxy's certificate.
- The server certificate, which belongs to `mcp-proxy`.

Both tokens and certificates have expiry dates that you should track. Scheduled runs of `setup` renew the server certificate, but the recommended practice is still to keep track of the dates for tokens and certificates alike.